**A clear request in place of a steering trick**

Stating a request clearly in the `user` message should be enough to avoid unnecessary refusals from Claude 4.6 and later models, because Claude has become much better at appropriate refusals. Developers previously handled the problem by supplying a partial assistant message that nudged Claude past the refusal, a technique named prefill. Code that still does so on the last assistant turn gets a 400 error from those models and from Claude Mythos Preview.